Fixed fields are the request parameters that a hand-sent continue request must repeat from the create request of its message thread (beta, the Claude Messages API's briefly stored conversation). A continue request drops `system`, `tools` and older messages but keeps these unchanged. Python code written for this passes the following three arguments, with the same values, on its create call, its continue call and its fallback call without `thread`. Here `cache_control` is a top-level argument of `client.beta.messages.create`.

```python
model="claude-opus-5-6", max_tokens=16000, cache_control={"type": "ephemeral"},
```